After a tool upgrade, a software testing agent stops working on large monitors. It used to send full screenshots through an earlier computer tool version, and it now uses `computer_toolset_20260801`, where the same screenshots are refused.

The versions treat oversized screenshots differently. With `computer_toolset_20260801` or `browser_toolset_20260801`, a screenshot over the model's image limits is rejected when it is returned as a `tool_result`; it is not resized. Earlier computer tool versions downscale it like any other image.

The fix is the same in both cases. The agent resizes each screenshot first, to fit 2576 px and 4784 visual tokens on Claude 4.7 and later models, or 1568 px and 1568 tokens on all others. It then scales Claude's coordinates back to the screen before clicking, with `x * screen_width / resized_width` and the matching formula for y.